**Gift pyramid in the Claude app**

An inline gift pyramid is an interactive visual that Claude draws inside a conversation in the Claude app after a user types a fundraising campaign goal, such as a $2M capital campaign. The pyramid is tiered from the lead gift (the largest single donation) down to smaller gift levels. Its purpose is to help someone judge whether a campaign is feasible before saying yes to it, or before committing to a feasibility study.